**Q: People on my team keep asking for more usage in Claude, and I'd love to handle those asks from our own tooling. Can I list them and say yes or no programmatically?**

You can, with the spend limit increase requests resource of the Claude Enterprise Admin API. An increase request is a member's submitted ask for a higher cap on their usage credit spending, and four endpoints work that queue:

```
GET  /v1/organizations/spend_limit_increase_requests
GET  /v1/organizations/spend_limit_increase_requests/{id}
POST /v1/organizations/spend_limit_increase_requests/{id}/approve
POST /v1/organizations/spend_limit_increase_requests/{id}/deny
```

The first lists members' requests along with the context needed to decide, the second fetches a single request by ID, and the last two approve or deny it. The API is in public beta and requires a Claude Enterprise plan with usage credits enabled.